**Finding the drop-block setting from Go, C#, Java or PHP**

A Go or C# developer who wants the Claude API to discard thinking blocks in turns kept behind a compaction summary looks for `PrefixMismatchBehavior`. Someone doing the same in Java or PHP looks for `prefixMismatchBehavior`. Both are spellings of one thinking block binding setting, `prefix_mismatch_behavior`. The value for this purpose is `"drop_block"`, the required beta header is `thinking-binding-controls-2026-08-01`, and Claude Sonnet 5.5 and Claude Haiku 5.5 support it only under `thinking: {"type": "adaptive"}`.